A release engineer wants to inspect exactly what will be sent to Anthropic before anything is created in her account. The deploy script in the anthropics/commerce-agents repository allows this because it is a dry run by default. It resolves the merchant agent's manifest through `commerce_common.manifest` and prints the `/v1/agents` body:

```bash
scripts/deploy_managed_agent.sh merchant-agent/managed-agents/merchant-agent
```

When the body looks right, she exports her API key and the HTTPS address of her MCP server, then adds `--live`:

```bash
export ANTHROPIC_API_KEY=<API_KEY>
export MERCHANT_MCP_URL=https://<YOUR_HOST>/mcp
scripts/deploy_managed_agent.sh merchant-agent/managed-agents/merchant-agent --live
```

The live deploy uploads the five skills, creates the agent on the Managed Agents API (beta), and prints the agent's id, which she needs when creating sessions.